A Claude API cost total that prices everything at the main model's rate leaves out any advisor work, since that is charged separately at the advisor model's price. To include it, loop over `usage.iterations`, keep entries with `type` equal to `"advisor_message"`, and price each at its `model`. In this Python example, `usage_cost` is a function that converts a usage object to dollars for a given model:

```python
advisor_cost = sum(
    usage_cost(it, model=it.model)
    for it in getattr(usage, "iterations", None) or []
    if getattr(it, "type", None) == "advisor_message"
)
```